**How to build and test a content moderation template with Anthropic's prompt generator**

These steps follow Anthropic's May 20, 2024 description of the prompt generator in the Anthropic Console, a feature meant both to help newcomers to prompt engineering and to save time for experienced prompt engineers.

1. **Describe the task in detail.** Anthropic says results are best when the generator receives detailed information about the task and the output formatting you want. For moderation, explain that chat transcripts must be judged against a policy, and state the format in which the verdict should come back.

2. **Read how the template sets a role.** Role setting is the practice of encouraging Claude to adopt the characteristics of an expert at the task. In Anthropic's content moderation example, it reads: "You will be acting as a content moderator to classify chat transcripts as either approved or rejected based on a provided content moderation policy."

3. **Check for examples.** In some cases the template contains sample inputs and outputs that Claude wrote to direct itself toward the answers it thinks you want. If their format differs from the one you need, edit them until they match.

4. **Find the variables.** A variable is an input field for custom data. The generator writes variables in handlebars notation, with the name inside double curly braces, as in `{{CODE}}` from Anthropic's code translation template.

5. **Use the template as an evaluation tool.** Upload your content policy along with a range of different chat transcripts, and observe how Claude behaves. Anthropic presents this process as a way to ensure that an application responds appropriately across a variety of situations.